While budgeting staff time for an internal tender-drafting assistant, a manager at a civil-engineering firm assumes that Anthropic's own people will keep looking at anything suspicious.

Under Enterprise Frontier Safeguards (EFS, in beta) on Claude Models on Google Cloud (Anthropic managed), that work moves to the firm. Anthropic Human Review, the review done by a small, specialized team at Anthropic, is always off with EFS. The Claude Console turns it off when the workspace is saved or created with the firm's bucket. Once the change takes effect, that team no longer reviews the workspace's new prompts and responses.

From then on, the firm's reviewers handle the Safety Cases that Anthropic sends. There are 7 days to respond, counted from when Anthropic sends a Safety Case, so someone needs to monitor the bucket.